An orchestra's operations team would like a searchable collection of staff conversations with Claude about tour planning, captured as they happen. Nothing should ever be blocked, and so far people paste chats into a shared document by hand.

For a Claude Enterprise organization, the only kind that has Inference hooks, an always-allow server does this job. Anthropic sends the server a signed `POST` carrying the transcript of each governed request; that payload is the frame. The server returns `{"action": "allow"}` unconditionally and persists the frame after responding.

This Python method belongs in a `BaseHTTPRequestHandler` subclass, and `save_frame` is your own storage function:

```python
def do_POST(self):
    frame = self.rfile.read(int(self.headers.get("Content-Length", 0)))
    verdict = b'{"action": "allow"}'
    self.send_response(200)
    self.send_header("Content-Type", "application/json")
    self.send_header("Content-Length", str(len(verdict)))
    self.end_headers()
    self.wfile.write(verdict)
    save_frame(frame)
```

As written, the handler accepts unsigned requests too, so add signature verification before enforcing.